For a restaurant booking assistant, a developer wrote a function that reserves tables, and she needs a rule for when her code should execute a request from the agent. Her first draft ran every request once the session paused.

Her Claude Managed Agents session has async tools enabled, meaning the agent keeps working while calls run and an idle event might never come. The rule lives on the `agent.custom_tool_use` event, which announces a call to a custom tool, one that her client executes. When `evaluated_permission` is `allow`, she starts the tool right away. When it is `deny`, the call must not be run at all. The value `ask` needs a confirmation first. In Python, with `run` as her own function that executes the tool and sends the result:

```python
import threading

if event.type == "agent.custom_tool_use":
    if event.evaluated_permission == "allow":
        threading.Thread(target=run, args=(event,)).start()
    elif event.evaluated_permission == "deny":
        pass  # never run this call
```